When people in a Claude Enterprise organization get no maps or image search results, a likely cause is the plan's default, which leaves these features switched off. The fix belongs to an Owner or Primary Owner, who should know that activating them sends some data to third-party services (Google Maps and Bing Image Search). That person makes the change under Organization settings > Capabilities.